`/plugin` is the first command to run in a Claude Code session when a managed plugin or its PreModelSwitch hooks, which run before a model switch and can block it, fail to load. Open the **Errors** tab to see what failed. If nothing is listed, start a new session from your shell, switch to a different model, and read the debug log:

```bash
claude --debug
```

After you fix the plugin, or a plugin update brings your admin's fix to your machine, run `/reload-plugins` in your session to get its hooks running.